**I've been stuck on Claude's Entra ID single sign-on for a while and want to ask for help. What should I send so I don't get a reply asking for more details?**

Include two things when you contact Claude's Support team about a Microsoft Entra ID SSO problem: your Entra tenant ID and a screenshot of your SAML configuration. Before writing in, the Help Center article "Set up single sign-on" is also worth a look, as it covers the end-to-end flow, including domain verification and choosing a provisioning approach. Values such as the Entity ID and Reply URL come from the WorkOS setup flow in Claude's Identity and access settings, not from Support.